**Q: Once we're on Claude centralized management, who creates Compliance API keys? Do child orgs lose the ability?**

Child organizations, the individual Claude organizations under your company's parent organization, can still create keys for their own organization. What centralized management (in beta on Enterprise plans) adds is a parent-level home for keys.

On the API keys page at admin.claude.com, parent organization owners and admins can create parent-level Compliance API keys directly. The same page lets them see, disable and delete parent-level keys that were created from any child organization. So if a parent-level key was created from a child organization, a parent owner or admin can find it on that page and disable or delete it there.